**I added a Claude Code plugin marketplace from a folder on my laptop. Do version ranges on dependencies still work there, or is that only for hosted repos?**

They can work locally. For a plugin that the marketplace references by a relative path, a marketplace added as a local folder path resolves version constraints against that folder's git tags, provided the folder is a git repository. Tags named like `secrets-vault--v2.1.0` in the folder are what a range such as `~2.1.0` is matched against.

If the folder isn't a git repository, it has no tags to match. Claude Code then installs the dependency from whatever the folder currently contains.